**Q: My request logs show a POST when I update a memory store through the Anthropic TypeScript SDK. Shouldn't that be PATCH or PUT? Is something broken?**

Nothing is broken. The beta method `client.beta.memoryStores.update` uses POST, and neither PUT nor PATCH is involved. The request goes to /v1/memory_stores/{memory_store_id}, the same path that `retrieve` reads with GET. Only the HTTP verb separates the two calls.

Each method takes the store's ID as its first argument and a params object as its second, and each returns a `BetaManagedAgentsMemoryStore`.

```ts
// GET /v1/memory_stores/{memory_store_id}
client.beta.memoryStores.retrieve(memoryStoreID, { ...params });

// POST /v1/memory_stores/{memory_store_id}
client.beta.memoryStores.update(memoryStoreID, { ...params });
```